**Q: I sometimes answer reviews myself from my phone. Will Claude end up writing a second reply to those when I run the review-reputation skill?**

The skill's instructions are written to prevent that. In Anthropic's Small Business plugin, the review-reputation skill tells Claude not to respond to a review the owner has already answered. It also puts the check at the very start: "Check for an existing owner response before drafting anything." Under those instructions, Claude first looks for a reply from you on each review. Where one exists, such as a response you typed on your phone last week, Claude is to leave that review alone and write no draft for it.